**Q: What kind of file do I get from the ic-memo skill, and can it follow our firm's house layout?**

By default, the ic-memo skill in Anthropic's anthropics/financial-services repository calls for a Word document (.docx) with professional formatting. Markdown is the alternative, intended for quick review. The skill tells Claude to include tables for financials and returns, not just prose, in the investment committee memo.

A house layout is supported if you supply it. The skill's notes say, "Use the firm's standard memo template if the user provides one". The skill also defines its own standard nine-section format, running from Executive Summary to Recommendation.